**Checklist for a Claude Mythos 5.2 prompt review**

*I've been asked to audit our coding agent's prompts for Claude Mythos 5.2. What headings should my review have?*

Use the topics in "Prompting Claude Fable 5.2", Anthropic's guide for both Claude Fable 5.2 and Claude Mythos 5.2. It describes ten areas where prompting these models differs from earlier models:

1. Effort calibration
2. Finishing long tasks
3. Approvals
4. Code ownership
5. User-facing progress updates
6. Subagent delegation
7. Caution that builds up
8. Prompts and harnesses designed for earlier models
9. Final reports
10. Safeguard refusals

Read that guide before you apply Claude's general prompting techniques to the agent.